# How to install or change a request hook on the self-hosted Agent Proxy

A request hook is the executable named `request` that Claude Code's self-hosted Agent Proxy runs to pass, block, or answer requests. The proxy executes `request` on each request, so a new or changed hook goes somewhere that the running proxy doesn't use yet.

1. **Stage it.** Put `request` in a new root-owned hooks folder on a VM, or in a new ConfigMap in Kubernetes.
2. **Read it, then test it.** Before the hook runs for the first time, test runs included, read the whole installed `request` file or the ConfigMap's `request` data, plus any file that it runs. Check it against the rules for a request hook, such as failing closed and not logging or storing `Authorization` values or bodies. Test it after that.
3. **Switch over.** Set `SELF_HOSTED_AGENT_PROXY_HOOKS_DIR` to the new folder, or point the pod's mount at the new ConfigMap, and restart the proxy. In Kubernetes, restarting means rolling out the changed pod spec and waiting for the rollout. If the proxy stays down longer than a runner's lease, the runner can exit and interrupt its sessions.
4. **Check the startup log.** Read the log from that start through its `agent_proxy_listening` line, and confirm that it contains no `agent_proxy_hook_missing` line.
5. **Send a live request.** From a session, send one request that the hook should block or answer, aimed at a path that doesn't exist or another safe target. Its `agent_proxy_hook_answered` log line should have a `reason` of `block` or `respond`. A 403 alone doesn't confirm the hook, because Anthropic's check can also produce one.